**My manager wants a short justification for turning on IP allowlisting in Claude. What threats does it address?**

There are two, and both involve stolen credentials. The first is a leaked API key. Because covered requests are accepted only from IP ranges you trust, an attacker who holds the key has a much harder time using it. The second is a stolen user sign-in: a Claude Enterprise organization has its own allowlist, which admits people to the covered apps only from listed ranges and makes a hijacked login much harder to exploit. For the business case, the feature can prevent data leaks and lower the odds of being charged for abusive use. Mention that it is in beta, so settings and behavior can change.